# Self-test: predict the result of a Bundle repository update

Each scenario uses Update Bundle Repositories in the Claude Tag API (beta, Claude Enterprise organizations only), which replaces a Bundle's write access or read-only list with the one you send. Assume that you are allowed to add whatever took a former name.

**1.** `orbit/app` was deleted, and a new repository took its name. Your old file still lists `orbit/app`.
*The name is accepted, and the new repository gains access. A transfer of the original is treated the same way.*

**2.** `orbit/ui` became `orbit/ui-2`, then `orbit/ui-3`, with no update to the Bundle's stored name in between. Another repository now owns `orbit/ui-2`, and you send only that.
*A middle name is accepted. The newcomer is granted access, and `orbit/ui-3` is removed because you left it out.*

**3.** The GitHub organization `orbit` was renamed, and another connected organization took the name. You send `orbit/*`.
*Access goes to the organization now called `orbit`, and the renamed one drops out unless you list it.*

**4.** `orbit/db` became `orbit/db-old`, and its name was reused. You send both names.
*Including the current name makes the former one acceptable, so both repositories are granted. The former name alone would also pass if the list had changed after the rename, leaving the new name stored.*

**5.** A read-only list built in claude.ai has 1,150 entries. You send back 1,100 of them.
*The removals succeed, because lists above 1,000 can be read, returned and shortened.*

**6.** You send those 1,100 entries plus one new repository.
*The response is `400` with `repository_limit_exceeded`. To add an entry, the same request must bring the list down to 1,000.*